**No token, a reverted value, or an extra flag**

Each deployment tool asks for something different when a Claude Enterprise MCP tunnel that uses your own certificate authority (CA) has to run setup again. On the first Docker Compose host, no token is involved, and `docker compose run --rm -T setup` is the whole command. Argo CD needs a full sync with `setup.skip: false`, after which the value goes back to `true`. Helm, provided you are applying a change and not recovering from a failed first install or upgrade, takes one flag following `-f values.yaml`: `--set setup.force=true`.